**Q: My local Claude Code session and one of my cloud sessions had a good back-and-forth going, and after many replies the messages just stopped arriving. Do I need to start both over?**

You can pick the exchange up again: type a prompt in one of the sessions in the chain. In cross-session messaging, where Claude sends text between your Claude Code sessions, delivery can stop when a chain of replies grows long. A chain that includes a session beyond the current machine, like yours, is one example of where this happens.

If messages still don't arrive, check Remote Control. A cloud session appears only while your local session is connected to Remote Control, which needs a claude.ai sign-in as the active authentication. Type `/list-agents` (also available as `/peers`) to check the session.